Race officers use a sailing regatta assistant that has fetched wind and start times for Claude, but its developer is unsure how to get from raw lookups to a sentence for the screen.

After parallel tool calls, meaning several tool requests in one response, the Claude API conversation continues with two appended messages: Claude's own turn, and one user message holding all results. In the Python SDK:

```python
messages.extend(
    [
        {"role": "assistant", "content": response.content},
        {"role": "user", "content": tool_results},
    ]
)
final_response = client.messages.create(
    model="claude-opus-5-6", max_tokens=1024, messages=messages, tools=tools
)
final_text = next(
    block.text for block in final_response.content if block.type == "text"
)
```

`tool_results` is a single list with every `tool_result` block. The second request passes the updated `messages` and the same `tools`, and `next(...)` picks the first text block as the answer.